**Q: As far as I know, committing `.claude/settings.json` is the only way to hand Claude Code hooks to other people. Right?**

That's one way, but Claude Code has four more shareable locations beyond the user, project, and local settings files:

- **Managed policy settings** are admin-controlled and apply organization-wide.
- **A plugin's `hooks/hooks.json`** is bundled with the plugin, and its hooks are active when the plugin is enabled.
- **Skill frontmatter** defines hooks in the skill file itself, so they're shared with that file.
- **Subagent frontmatter** defines hooks in the subagent file, and they apply while that subagent is running.

For a hook that should reach the whole organization, an administrator uses managed policy settings. For one that matters only during a specific subagent's work, put it in that subagent's frontmatter.